Too many replies from Claude in one Slack thread and not wanting Claude in the channel at all are different problems, and Claude Tag, the Slack integration for Team and Enterprise plans, has a different answer for each. For the single thread, post in that thread and tell Claude Tag to be quiet. To take it out of the channel completely, run `/remove @Claude`.